`anthropics/ClaudeForFoundationModels` is the GitHub repository of Claude for Foundation Models, the Swift package that lets apps use Claude as a server-side language model in Apple's Foundation Models framework. Its issue tracker welcomes bug reports. Pull requests follow a different rule: during the package's beta period, those from external contributors are not being accepted. An outside developer therefore takes part in the beta by describing problems in GitHub issues and not by submitting code changes for merging.